**The chats aged out, but the security statuses are still there**

A developer of a knitting-pattern generator notices that security statuses entered long ago still appear in claude.ai. His organization set its own limit on how long conversations are kept, that limit has passed, and its Claude Code usage runs with zero data retention (ZDR). He suspects a bug.

Nothing is broken. The statuses are Security posture attestations, which record how an organization stands on a security control. Each consists of fields, such as the value and date, and a comment, the written answer saved with it. When a custom conversation retention period passes, both parts are kept. Under ZDR for Claude Code, both parts are stored.

If he wants one gone, someone has to clear the attestation. Otherwise it stays until Anthropic deletes it along with the organization.